Once content has been uploaded with the Claude Files API, a Messages API request brings it in by ID, and the kind of content decides which block holds that ID. PDFs and plain text go in a `document` block, a file for the code execution tool goes in a `container_upload` block, and a picture goes in an `image` block. For a picture, the `file_id` is placed as follows:

```json
{
  "type": "image",
  "source": {
    "type": "file",
    "file_id": "file_011CPMxVD3fHLUhvTqtsQA5w"
  }
}
```